**Choosing tools for a test runner or a code editor subagent (Claude Agent SDK)**

Running a test suite requires executing commands and studying what they print. Changing code requires reading and writing files, with no command execution at all. A Claude Agent SDK subagent, which is an agent instance spawned for one subtask, can be matched to either job. The test runner lists `Bash`, `Read`, and `Grep`. The editor lists `Read`, `Edit`, `Write`, `Grep`, and `Glob`, leaving `Bash` out. Each list goes in the `tools` field, shown here in TypeScript:

```typescript
tools: ["Bash", "Read", "Grep"]                   // runs tests
tools: ["Read", "Edit", "Write", "Grep", "Glob"]  // modifies code
```

Enabling `memory` adds Read, Write, and Edit to a list that lacks them.